**`mcp_server_name`: linking a toolset to its MCP server**

`mcp_server_name` appears in an `mcp_toolset` entry of a Claude Managed Agents agent definition and names the server, declared in `mcp_servers`, that the entry grants access to. The same entry's `default_config` holds the `permission_policy`.

```json
{
  "mcp_servers": [{ "type": "url", "name": "github", "url": "https://mcp.example.com/github" }],
  "tools": [
    {
      "type": "mcp_toolset",
      "mcp_server_name": "github",
      "default_config": { "permission_policy": { "type": "auto" } }
    }
  ]
}
```

With `auto` as shown, the server evaluates each call, and calls to this third-party service can run with no review.